**The type of `amount` in `cost_report`**

The `amount` field on `cost_report` results in Anthropic's Usage & Cost Admin API should be handled as either a string or a number. The Claude Cookbook's Python code tests it with `isinstance(amount, str)` and converts a string with `float(amount)`. If that conversion raises `ValueError` or `TypeError`, the amount falls back to 0. Here `result` is one entry of a time bucket's `results` list:

```python
amount = result.get("amount", 0)
if isinstance(amount, str):
    try:
        amount = float(amount)
    except (ValueError, TypeError):
        amount = 0
```